Two engineers on a payments team want different things from their CI assistant. Lucia wants to write its standing instructions herself, casting it as a backend specialist. Marcus wants to keep the default instructions and add one rule about reviewing its own code.

The Claude Code Base Action (`anthropics/claude-code-base-action`) covers both through flags in the `claude_args` input. The `--system-prompt "..."` flag sets a custom system prompt, which suits Lucia:

```yaml
claude_args: |
  --system-prompt "You are a senior backend engineer. Focus on security, performance, and maintainability."
  --allowedTools "Bash(git:*),Read,Glob,Grep"
```

The `--append-system-prompt "..."` flag appends text to the default system prompt, which suits Marcus:

```yaml
claude_args: |
  --append-system-prompt "After writing code, be sure to code review yourself."
  --allowedTools "Bash(git:*),Read,Glob,Grep"
```

Both blocks come from the README's usage examples.